**Reading a `usage` block after a code execution call on the Claude API**

Suppose a request asks Claude to compute statistics with the code execution tool, which runs in a container. The request includes neither web search nor web fetch. The response reports:

```json
{
  "usage": {
    "input_tokens": 105,
    "output_tokens": 239,
    "server_tool_use": {
      "code_execution_requests": 1
    }
  }
}
```

**`input_tokens` and `output_tokens`.** Every tool use request is billed for the tokens it sends and generates. Tools add to those tokens in three places: the names, descriptions and schemas in the `tools` parameter, `tool_use` content blocks in requests and responses, and `tool_result` content blocks in requests. For a client-side tool this token bill is the whole price, as it is for any other Claude API request.

**`server_tool_use`.** Server-side tools can add a usage-based charge on top of tokens. Web search, for example, charges for each search performed.

**`code_execution_requests`.** This field, nested under `usage.server_tool_use`, is where the response tracks code execution usage. The value here is 1.

**What the charge is based on.** When a request lacks `web_search_20260209`, `web_fetch_20260209` or a later version of either, code execution is billed by execution time, tracked apart from tokens. These rules apply:

- Execution time has a 5-minute minimum.
- An organization gets 1,550 free hours each month.
- Usage past that allowance costs $0.05 USD per hour, per container.
- Files included in a request are preloaded onto the container, so execution time is billed even if the tool is never called.

Because of the last rule, a cost report should record which requests carried files as well as the value of `code_execution_requests`.